**Q: Say my brief claims opposing counsel said three things, and I've got one transcript page that really only shows the third. How does brief-section-drafter want that handled?**

Split the cite or narrow the claim. The brief-section-drafter skill, in the litigation-legal plugin of Anthropic's claude-for-legal repository, requires a pinpoint cite, meaning a citation to a specific page or passage, to support the whole proposition. If the brief says opposing counsel said X, Y and Z, a single pinpoint must support all three.

When the pinpoint supports only Z, the skill gives two options. The first is to split the cite so each element has its own page: "said X (Tr. p. 10), Y (Tr. p. 12), and Z (Tr. p. 15)". The second is to narrow the proposition to what the pinpoint actually supports.